Reading per-project chat activity through the Claude API depends on both the plan and the key. Claude Enterprise is the plan on which this data is offered, and `read:analytics` is the scope that the API key has to hold. With those two in place, a caller can use Get Chat Project Usage at `GET /v1/organizations/analytics/apps/chat/projects`. Sending an `anthropic-version` header is not required there.

```bash
curl https://api.anthropic.com/v1/organizations/analytics/apps/chat/projects \
    -H "Authorization: Bearer $ANTHROPIC_API_KEY"
```